**Questions and answers: the shape of a Claude Code permission rule**

*What does a rule look like?*
It takes one of two forms, `Tool` or `Tool(specifier)`.

*What does a tool name with no parentheses match?*
Every use of that tool. `Bash` covers all Bash commands, `WebFetch` covers all web fetch requests, and `Read` covers all `Read` tool calls.

*Is `Bash(*)` different from `Bash`?*
No. The two are equivalent and match all Bash commands. When either is a deny rule, Claude Code removes the Bash tool from Claude's context.

*How do I match something narrower?*
Put a specifier in the parentheses. `Bash(npm run build)` matches that exact command. `Read(./.env)` matches reading the `.env` file in the current directory. `WebFetch(domain:example.com)` matches fetch requests to example.com.

*Do allow rules still count in the `dontAsk` permission mode?*
Yes. `dontAsk` auto-denies each call that would otherwise prompt, but tools pre-approved with `/permissions` or `permissions.allow` rules still run, as do file reads in your working directories and other actions needing no approval. With the settings below, the build command is pre-approved:

```json
{
  "permissions": {
    "allow": ["Bash(npm run build)"]
  }
}
```

Two exceptions apply. `AskUserQuestion` and some other calls are denied in `dontAsk` regardless of your allow rules, and in some setups an installed mod can still approve some of the calls that would have prompted.